Marta maintains a mapping website and wants help fixing misplaced labels, so she attaches a full-resolution map export to Claude Code. The reply is:

```text
Unable to resize image — dimensions exceed the 2000x2000px limit and image processing failed. Please resize the image to reduce its pixel dimensions.
```

Claude Code normally shrinks large images automatically, but here its processing failed, so the job falls to her. When an `Unable to resize image` message reports a dimension limit, she resizes the image below that limit before attaching it. The number can differ, for example `2576x2576px`, so she uses the one shown.

A related form concerns size: it says the image exceeds the API limit and compression failed. For that one she would resize or recompress the file below the stated limit, or use a smaller image, then attach it again.